The dental-lab ordering system that Tomás supports has agents on a self-hosted Claude Managed Agents server that nobody has updated since installation. His manager asks him to switch on automatic review of agent sessions, and he wants to know what to arrange first.

The feature is risk detection, which checks chosen agents and lists the risks that it finds. Tomás has two things to verify. First, the server must run a self-hosted Claude Managed Agents release that includes risk detection. If the installed release lacks it, the way forward is to upgrade the server to one that has it. Second, whoever turns the feature on in the console on the server needs the `admin` role, so Tomás either holds that role or hands the task to someone who does. The server's inference credential must also be able to call Claude Haiku 5.5 (`claude-haiku-5-5`).